A study comparison that Claude produces from Benchling data can contain several parts. It can open with an overview of each study that gives the study ID, duration, animal model and principal investigator. A key differences table and a written explanation of how the studies differ can follow. The comparison can also cover the elements the studies share, list the key notebook entries for each one, and end with a conclusion.